The cloud-recording path in the Zoom plugin's Meeting SDK Bot (Linux) guide retrieves Zoom-hosted MP4, M4A or transcript assets after a meeting ends. It has three parts: meeting or account cloud recording settings, the `recording.completed` webhook and the recordings download API. The skills involved are `zoom-rest-api` and `zoom-webhooks`. In the guide's automatic flow it appears as an optional final step:

```text
Optional post-meeting cloud path
  -> zoom-webhooks recording.completed
  -> zoom-rest-api recordings download
```